Chunking text, working with text embeddings, searching lexically with BM25 and reranking results are all topics that Claude Academy teaches for building retrieval with Claude. The same run of lessons walks through the full RAG flow, shows its implementation, presents a multi-index RAG pipeline and closes with contextual retrieval. RAG stands for the section's name, "Retrieval Augmented Generation", which is part of the course "Claude with Google Cloud's Vertex AI".